**What finished looks like for MCP declarative file inputs**

One production host drawing a native file picker from the file input descriptor is the minimum adoption target, and conformance test coverage for the new schema keyword is another goal. Two or more Tier-1 SDKs also need reference implementations, starting with the TypeScript SDK, and the proposal (SEP) that defines the descriptor and its wire encoding has to be accepted. Together these four outcomes are the success criteria of the Model Context Protocol (MCP) File Uploads Working Group.